**Which commands a Claude Agent SDK session can run**

Commands that need no interactive terminal can be dispatched through the Claude Agent SDK, while `/theme`, `/terminal-setup` and others that need one are left off the session's list. What remains is a blend of Claude Code's built-ins, its bundled skills, the user-invocable skills you wrote, and any `.claude/commands/` files. MCP prompts can be exposed as commands too when the session configures MCP servers. To see the set for a given session, read the system message with subtype `init` and look at its `slash_commands` field.